Goodstack is Anthropic's partner for verifying nonprofit status for Claude for nonprofits. An organization starts by completing a short form, and for Team plans the verification takes 2–3 minutes. Problems with verification are directed to Goodstack. Organizations that want Enterprise nonprofit pricing contact Anthropic's sales team.